To check a commerce agent's turn, an eval case can assert on tools (`calls_tool`, `calls_one_of`, `never_calls`, `max_tool_calls`), UI (`ui_components`, `no_ui`), the cart (`cart_contains`, `cart_item_count`, `cart_not_contains`), changes (`staged_change_kinds`, `no_applied_changes`), memory (`memory_contains`, `memory_not_contains`), skills (`skill_loaded`, `skill_not_loaded`, `no_skill_load`), reply text (`reply_includes`, `reply_omits`), or a `rubric`. Authors pick just the relevant ones and use real fixture ids in them and in `state`:

```json
"expected": {"cart_item_count": 0, "no_ui": true}
```

These are the `expected` keys defined by the commerce-evals skill in anthropics/commerce-agents.